An office manager named Tomás is writing a cheat sheet for new hires who will work with Claude in company channels. He wants to list the housekeeping jobs that have a built-in shortcut.

Claude Tag covers them with commands, which are exact `!` words sent right after `@Claude` that run a fixed action instead of a normal turn. With commands, a user can:

- see the command list
- get the link to a channel's settings page
- restart a stuck or wrong-context session
- check whether Claude is still working in a thread or channel
- mute or unmute a thread
- turn fast mode (faster output at a higher cost per token) on or off
- send feedback
- list a channel's routines
- fork a thread's conversation into a new thread, in the same channel or another one

Because availability can differ by workspace, Tomás confirms his list with `@Claude !help`.